**403 on a continued conversation: two ways out**

A 403 error in Claude Code or the Claude Agent SDK can come from continuing a conversation that belongs to another organization, whichever model you use. Continuing requires a credential from the organization where the conversation started. Before supplying it, unset any key or token from a different organization, since that value can override your other credentials. Without access to the originating organization, the remaining choice is a new conversation.